**Need the old-to-new field mapping for RBAC objects in Anthropic's Admin API on `2026-10-21`.**

Claude API version `2026-10-21` dropped one field from each of three RBAC (role-based access control) objects in the Admin API:

| Object | No longer returned | Use instead |
|---|---|---|
| RBAC groups | `roles` | `role_ids` |
| RBAC group members | `group_id` | `rbac_group_id` |
| RBAC roles | `name` | `display_name` |

The group member change applies in one more place: the response to removing a member from a group also stopped returning `group_id`, so read `rbac_group_id` there too. With `anthropic-version: 2026-10-21`, the three old fields are absent from these responses, and any code that reads `roles`, `group_id`, or `name` from them has to switch to the replacement names.